Hikers ask a trail-planning app about closures, and Claude responds by calling both `web_search`, a server tool, and the app's own saved-routes function. The response stops with `stop_reason` set to `tool_use`. The code returns the routes and adds the line "Keep it brief" beneath them in the same message. The Claude API rejects it with `was found without a corresponding ... block`.

The search was still waiting to run, since its `server_tool_use` block had no result block, and the follow-up kept it from running. First confirm that the error message doesn't say the tool is missing from the request. If it doesn't, and the previous `stop_reason` was `tool_use`, the cause is content after the `tool_result` blocks in the user message. Send only the `tool_result` blocks, one for each client `tool_use` block, and leave the extra line out.